The IT manager of a regional construction supplier has put strong checks on everything sent to the company's helpdesk agent. A vendor now suggests checking the agent's replies too, and he doubts that a second check is needed.

Anthropic's guide "Zero Trust for AI agents" recommends it and calls it output filtering. Its purpose is to prevent agents from leaking sensitive data or producing harmful content. The guide's reasoning is that even well-secured agents can be manipulated into generating outputs that can potentially expose credentials, reveal confidential information, or enable social engineering attacks.

Screening incoming text therefore covers only one side. The guide says output controls constrain what agents can produce, limiting data leakage and harmful actions even when attackers succeed in compromising agent behavior. At its minimum Foundation tier, that means scanning outputs for sensitive data patterns, blocking or redacting matches, and logging filtering events.